**Code review question: the `skills` array has entries with `type: "anthropic"` and `type: "custom"`. What distinguishes them?**

Those are the two kinds of skill in Claude Managed Agents (beta). A skill is a reusable, filesystem-based package of expertise. An `anthropic` entry points to one of Anthropic's pre-built skills, referenced by name, such as `xlsx`. A `custom` entry points to a skill that your organization created through the Skills API, referenced by its `skill_id` plus an optional `version`. In TypeScript:

```ts
const agent = await client.beta.agents.create({
  name: "Reporting Agent",
  model: "claude-opus-5-6",
  system: "You prepare monthly reports.",
  skills: [
    { type: "anthropic", skill_id: "docx" },
    { type: "custom", skill_id: "skill_abc123" },
  ],
});
```

Both entries here omit `version`, which is optional on either kind and defaults to `"latest"`.